List Workspace Rate Limits is one of the Claude API's beta organization endpoints. It lists the rate limits of a single workspace, and it is called with the HTTP method `GET`:

```
GET /v1/organizations/workspaces/{workspace_id}/rate_limits
```

The path contains one placeholder, `{workspace_id}`, which stands for the workspace whose rate limits are listed.